The July 23, 2026 update to Claude's voice mode was released in beta, and Anthropic made it available to all chat users on mobile, desktop and web. The company added that it works best from a phone. In the Claude mobile app, a user starts voice mode by tapping the sound wave icon.